`virtualAudioSpeaker` is a field of `ZoomVideoSDKSessionContext` that the Zoom plugin's Video SDK Linux session-join example recommends setting when there is no audio on headless Linux. It is assigned a new `VirtualSpeaker` object, which works only if a `VirtualSpeaker` class has been implemented; the example's `main.cpp` leaves the line commented out with a note to uncomment it in that case. The Zoom plugin is partner-built and sits in Anthropic's knowledge-work-plugins repository.

```cpp
session_context.virtualAudioSpeaker = new VirtualSpeaker();
```